`tool_use_block.name` and `tool_use_block.input` are the two attributes that an application reads to run a tool requested through the Claude API. The name selects the function, and the input holds its arguments. In the Claude Cookbook's Python example for Claude Sonnet 5.5, `weather` and `news` are mock functions, and any unrecognized name produces `{"error": "Unknown tool"}` as the result.

```python
if tool_use_block.name == "weather":
    tool_result = weather(tool_use_block.input["location"])
elif tool_use_block.name == "news":
    tool_result = news(tool_use_block.input["topic"])
else:
    tool_result = {"error": "Unknown tool"}
```